Anthropic's Commercial Terms of Service automatically incorporate an addendum on data processing. That document is the Data Processing Addendum, abbreviated DPA, and Anthropic makes it available to view. For a Claude Enterprise administrator, this automatic inclusion differs from the Business Associate Agreement (BAA), which an organization requests and executes with Anthropic.